**Two ways to keep a beta-era schema request valid**

Code that still sends its schema to the Claude API in the deprecated `output_format` field has two ways to avoid a 400 error. One is to keep the field and include the `structured-outputs-2025-11-13` beta header, which leaves the integration on a deprecated path. The other is the migration: relocate the schema so the request no longer depends on a beta header at all. The field that receives the schema in the migrated structured outputs request is `output_config.format`.